**Q: So we don't have to automate the whole loop on day one, and people stay responsible for judgment calls? I want to check I've understood Anthropic's AI-native SDLC playbook.**

You have it right on both counts. The playbook advises prompting each step of the software development lifecycle (SDLC) by hand at first. The end state is a loop in which each accepted artifact, such as an `intent.md` or `spec.md` file committed to version control, fires the next gate. Humans remain accountable for every decision that requires judgment. What changes is where their attention goes: it concentrates at the gates, where people review what the agent flagged rather than starting each stage from scratch.